Contributors who want to write or change examples for the Anthropic SDK for Java have a directory that the code generator leaves alone. In the anthropics/anthropic-sdk-java repository, where most code is generated, that place is `anthropic-java-example/`. The generator will never modify its contents, so editing and adding files there is unrestricted. Running an example goes through Gradle:

```sh
$ ./gradlew :anthropic-java-example:run
```